Ravi runs the platform team at a retailer. He knows roughly how heavily his developers use Claude Code, but he wants to see which AI models consume the tokens and what each one costs.

Each daily record in the Claude Code Usage Report, the beta Claude API endpoint `GET /v1/organizations/usage_report/claude_code`, includes a `model_breakdown` array that splits token usage and cost by model. One entry looks like this:

```json
{
  "estimated_cost": {"amount": 42, "currency": "USD"},
  "model": "claude-sonnet-5-5",
  "tokens": {
    "cache_creation": 890,
    "cache_read": 3420,
    "input": 23100,
    "output": 5680
  }
}
```

`model` names the model used for the Claude Code interactions. `tokens` counts `input`, `cache_creation` and `cache_read` tokens consumed and `output` tokens generated. `estimated_cost` is an estimate whose `amount` is in minor currency units, cents for USD. Ravi sums the entries by `model` across the day's records.